Sort criteria for a science exit ticket are stored apart from the ticket's prompt in the `k12-lesson-plan-creation` skill, which Anthropic publishes in anthropics/k12-teacher-skills. Claude writes the criteria as a `cards` block and positions it in the lesson plan once the exit ticket has been pulled in, with `example_lesson.json` as the model to follow. The ticket itself needs only a prompt for students and, optionally, a collection note for the teacher:

```
{student: <prompt>, teacher?: <collection note>}
```

That object is the `shared.exit_ticket` entry of `lesson.json`.